Keeping thinking for just the turn in progress is the default on three groups of Claude models: Haiku up to and including Claude Haiku 4.5, Sonnet up to and including Claude Sonnet 4.5, and Opus up to and including Claude Opus 4.1. The default takes effect whenever a Claude API request doesn't contain the thinking block clearing strategy, `clear_thinking_20251015`, which is part of context editing (beta).